Why does a single pause frequency work as a guide across Claude models? All current models apply identical cache-write multipliers, and none charges more than a tenth of the input price for a cache read. Prices therefore put every model's break-even between the 5-minute and 1-hour prompt caches near the figure worked out for Claude Opus 5.5 and Claude Sonnet 5.5: about 1 turn in 30 following a pause. On Claude Sonnet 5.5, costs were roughly level at 1 in 20, and the 5-minute cache ran 54% higher at 1 in 10. The 1-in-20 rule adds a margin above that break-even.